Sergei writes integration tests for a Rust service at an online grocer, using a mock HTTP server in place of the real API. Following habit, he registers PATCH handlers for every edit operation. None of them ever fire, and his edit tests fail.

The handlers listen for the wrong verb. In the Anthropic Rust SDK, the beta `update` methods for these Managed Agents objects, all reached through `client.beta()`, send `POST` to the object's own path, not PUT or PATCH:

- session resources: `POST /v1/sessions/{session_id}/resources/{resource_id}`
- deployments: `POST /v1/deployments/{deployment_id}`
- vaults: `POST /v1/vaults/{vault_id}`
- vault credentials: `POST /v1/vaults/{vault_id}/credentials/{credential_id}`
- memory stores: `POST /v1/memory_stores/{memory_store_id}`

Each path is the same one that `retrieve` reads with GET. Sergei switches his mock handlers to POST on those five paths.